**Q: If we use self-hosted sandboxes with Claude Managed Agents, Anthropic still takes care of locking the sandbox down, correct?**

That's a mistaken assumption. With self-hosted sandboxes in Claude Managed Agents, four security areas belong to the customer:

- hardening
- egress
- key custody
- trust boundaries

In practice, your team hardens the sandbox, controls its outbound traffic, safeguards the keys and maintains the trust boundaries. Give each area an owner when you plan the deployment. This split applies to the self-hosted option, configured with `config:{type:self_hosted}`. A dedicated security page, `https://platform.claude.com/docs/en/managed-agents/self-hosted-sandboxes-security.md`, sets what the customer owns against what Anthropic cannot do.